A device trial sponsor has 10 working days, counted from first notice of an unanticipated adverse device effect, to report the results of its evaluation under 812.46(b). The results go to the Food and Drug Administration, every reviewing Institutional Review Board and the participating investigators, and any additional reports the FDA requests must follow. The example wording for device protocols in Section 8.4.2 of the NIH/FDA protocol template, part of Anthropic's clinical-trial-protocol skill, attributes these sponsor duties to 21 CFR 812.150(b)(1).